Tomás graduated in May and has just installed a study plugin for bar prep. He is looking at an empty prompt and does not know what to type first.

With the law-student plugin from Anthropic's claude-for-legal repository, the first step is the cold-start-interview skill, which interviews the student and takes in study materials. Every skill in this plugin is invoked as `/law-student:<skill-name>`, so he types:

```
/law-student:cold-start-interview
```

The skill is meant for three occasions: a fresh install, a user saying "set up" or "get started", and re-probing connectors. Its argument hint lists two optional flags:

```
argument-hint: "[--redo] [--check-integrations]"
```

On his fresh install Tomás needs neither flag. Later, `--redo` lets him run the interview on a profile that is already filled in, and `--check-integrations` re-runs only the check of which integrations are available.